**Same URL, different result: GET on a session's `/events` works for me, POST returns 403. What am I missing on Claude Models on Google Cloud (Anthropic managed)?**

You're missing `sessions.update`. Google Cloud IAM checks a different permission for each of the two calls:

```
GET  /v1/sessions/{session_id}/events   sessions.get
POST /v1/sessions/{session_id}/events   sessions.update
```

Reading events needs `sessions.get`, which all three predefined roles hold. Sending events needs `sessions.update`, which only `roles/claude.user` (Claude User) and `roles/claude.admin` (Claude Admin) hold. Your pattern matches `roles/claude.viewer` (Claude Viewer), which is limited to `get` and `list` permissions. Ask for Claude User to be granted on the Google Cloud project, and the POST will be authorized.